**Keeping one extra page current across hillclimb rounds**

A hillclimb in the `claude-api` skill's eval tooling proceeds in rounds of tried changes, and an extra HTML page made alongside the builder's `report.html` has to keep up with them. The default is to regenerate the existing file whenever a step or a round completes; producing a separate file for every step is avoided. Anything lengthy is shown collapsed until the reader opens it. When the page includes a round that has not finished yet, that round is marked in the form `N/M cases`.